`"keep": "all"` on a `clear_thinking_20251015` edit tells the Claude API to retain every thinking block from earlier assistant turns. Kept blocks preserve the prompt cache, so this setting maximizes cache hits. The edit is part of context editing, which is in beta. With the Python SDK:

```python
client = anthropic.Anthropic()

response = client.beta.messages.create(
    model="claude-opus-5-6",
    max_tokens=16000,
    messages=[{"role": "user", "content": "Hello"}],
    betas=["context-management-2025-06-27"],
    context_management={
        "edits": [{"type": "clear_thinking_20251015", "keep": "all"}]
    },
)
```